Since reasoning was switched on, a tide-and-fishing planner that grabs the first item of Claude's reply no longer finds the answer there. The C# code had assumed that item zero was always the text for the angler.

In a response read through the Anthropic C# SDK, any `ThinkingBlock` entries, which hold Claude's reasoning, precede the `TextBlock` in `response.Content`. The fix is to loop over every block and narrow its type with the `TryPick*` methods:

```csharp
foreach (var block in response.Content)
{
    if (block.TryPickThinking(out ThinkingBlock? t))
    {
        Console.WriteLine($"[thinking] {t.Thinking}");
    }
    else if (block.TryPickText(out TextBlock? text))
    {
        Console.WriteLine(text.Text);
    }
}
```

The loop prints reasoning from `t.Thinking` and then the answer from `text.Text`. Thinking text is empty by default on Fable 5/5.1/5.2, Mythos 5/5.1/5.2, Opus 4.7+ and Sonnet 5+, unless the request sets `Display = Display.Summarized` on `ThinkingConfigAdaptive`.